**Asking for speed changed the model**

Two analysts on a finance team both send `@Claude !fast` in their own Slack threads to get quicker output. Dara's thread was running on Sonnet and now shows an Opus model. Lev's thread was already on Opus and shows no model change. Dara wonders whether something misfired.

Nothing did. In Claude Tag, which is Claude working in Slack, `!fast` turns on fast mode, meaning faster output at a higher cost per token. Fast mode runs on Opus models, so the command can change the model of the session (the conversation Claude runs for that thread) as well as its speed. A session on an Opus model stays on that model. A session on another model, such as Sonnet, is switched to the newest Opus model the user can use.

One condition applies to both analysts: replies speed up only if that Opus version supports fast mode.